# Worked example: three security questions from an MCP client developer

A developer building a Model Context Protocol (MCP) client has three questions and checks them against the agenda of the MCP Security Interest Group, the community's first stop for MCP-specific security topics.

**Question 1: an approved server now offers different tools.** The developer wants to know whether that counts as versioning, a reason for re-approval, or a security event. The group calls this area runtime drift and post-admission change. Its agenda has an entry on what `list_changed` means after a server has been approved. The entry's status is open and its champion slot is empty, so the developer treats the matter as still under discussion.

**Question 2: the client spawns a server from a local package.** Typosquatting, unpinned dependencies and unsigned artifacts are the worries here. The agenda includes supply-chain integrity, framed as a choice of home among three candidates: the protocol, the registry, or a companion standard. That entry is also open, with no one assigned to champion it.

**Question 3: how to isolate a stdio server process.** None of the agenda entries names this subject. The developer does not conclude that it is unwelcome, because the topic list reflects the current agenda, makes no claim to be complete, and will evolve as new areas of interest are identified. Process isolation for stdio and other non-HTTP transports is in fact within the group's scope, as part of transport-adjacent security.

The developer then joins `#security-ig` on the MCP Contributors Discord, where the group seeks contributors who engage with proposals and help drive work forward.